# Troubleshooting: Claude still does something on a blocked phone

These entries apply to Claude Team and Enterprise organizations that set Mobile app restriction, the setting that blocks work accounts on mobile, to Block unmanaged apps or Block all mobile apps.

**A voice call is still going.** Calls already open continue until they end, for up to about an hour.

**A Claude Code or Cowork screen keeps updating.** Most open screens stop within an hour. On some older app versions, an open Claude Code session has no time limit.

**Old content is visible.** A browser tab that was already open may show what it has for a while, and older Claude for iOS versions may still open files and images already on screen.

**Claude loads in a phone browser.** Both block options cover mobile browsers, and existing restrictions do so automatically starting December 9, 2026. Some mobile browsers can't be detected, however, and a few parts of Claude, such as Claude Design, still open.

**Notifications arrive.** Blocked apps may show notifications sent before the restriction, Anthropic product updates (not in Claude Duet), and notifications from other accounts or organizations. Mobile browser notifications may include short previews of Claude's responses.

**Dictation or read aloud works.** This may occasionally happen in blocked apps, including Claude Duet.

**An artifact opens in Claude for iOS.** Under Block unmanaged apps, some web content such as artifacts may still open.

**A computer is blocked.** Computers running Android count as mobile devices.

**A custom client connects.** The setting is a policy control for official apps and mobile browsers, and isn't built to stop modified apps, custom clients, or browsers that hide what they are. Add SSO, IP allowlisting (public beta, Enterprise plans), and device management.